**What exact commands go in our runbook for renewing the chart-created environment key? Self-hosted Claude Managed Agents, Kubernetes.**

There are two, and you run them at least once during the key's last 60 days. Work from the top directory of the archive for the release that is currently installed:

```bash
helm upgrade cma-server kubernetes/server/chart --namespace cma-server -f cma-server-values.yaml --wait
kubectl -n cma rollout restart deployment/cma-dispatcher
```

The first command upgrades the `cma-server` chart, which stores a new key in the Secret when the existing key expires within 60 days. The second restarts the dispatcher, the process that polls the server and creates sandbox pods for sessions, so that it reads the new key. Keep both lines in the runbook. This procedure covers only the key that the charts created, not keys that you created yourself.